Claude Fable 5.2 can make a long series of tool calls while writing little text for the user to read. It might also issue its first tool call without first saying what it's about to do. Both behaviors appear without any code change, so they belong on the list of things to check when prompts are carried over to Claude Fable 5.2. They matter most for keeping users informed during long turns.